A property-management firm runs Claude-based tools on three clouds, and an intern is asked to collect "whatever numbers Anthropic needs" before the team registers each environment. She comes back with a spreadsheet full of names, numbers and IDs, and wants to know which ones matter.

Linking a cloud account starts at https://portal.anthropic.com/linked-accounts in the Verification Portal. You click **Link account**, select the cloud, enter the account's ID, and click **Next**. The IDs are:

- **AWS:** the 12-digit account ID. You then answer **Which kind of AWS account is this?**
- **Google Cloud:** the project ID, not the project number.
- **Microsoft Azure:** the subscription ID and the directory (tenant) ID.

The portal then shows the setup for that account. Once a Google Cloud project is linked, the portal lists it by project number, even though the project ID was what you entered.